**Q: I write in LaTeX. I believe Claude Science renders it live while I edit a manuscript. True? And can it help with updates for my PI?**

True, and yes. Anthropic's Claude Science product guide lists manuscript drafting and editing with live rendering of both LaTeX and Markdown. For updates, Claude Science synthesizes progress reports and briefings for a PI (principal investigator) from two inputs: session history and lab notes. The guide files both use cases under "Polish and publish," the last of its three research lifecycle stages, where it says results become defensible outputs such as manuscripts edited in place.